The published evaluation bar for cutting a Claude API cost configuration over to production is around fifty cases, with at least five trials per configuration. That standard applies to the final cutover. For deciding whether to keep or revert an individual cost lever, a smaller project eval is acceptable as long as trials are repeated. At either size, a swing of one case is never grounds for a decision. Trials continue, within the approved measurement budget, until the result clears the noise.